A site reliability engineer, Mei, has an AWS access key, a secret and a session token in her shell. She is asked to register her organization's KMS key on Claude Platform on AWS and wonders where an Anthropic API key would fit.

The curl example for Create External Key on that platform doesn't use one. It authenticates with AWS SigV4, AWS's request signing, instead of a Bearer API key:

```bash
curl https://aws-external-anthropic.$AWS_REGION.api.aws/v1/organizations/external_keys \
    -H 'Content-Type: application/json' \
    -H 'anthropic-version: 2026-10-21' \
    --aws-sigv4 "aws:amz:$AWS_REGION:aws-external-anthropic" \
    --user "$AWS_ACCESS_KEY_ID:$AWS_SECRET_ACCESS_KEY" \
    -H "x-amz-security-token: $AWS_SESSION_TOKEN" \
    -H "anthropic-workspace-id: $ANTHROPIC_AWS_WORKSPACE_ID" \
    -d '{
          "provider_config": {
            "kms_arn": "arn:aws:kms:us-east-1:111122223333:key/abcd1234-5678-90ab-cdef-000011112222",
            "type": "aws"
          }
        }'
```

`--aws-sigv4` names the region and `aws-external-anthropic`, `--user` carries the key pair, and `x-amz-security-token` carries the session token. Mei omits `user_profile_id` only because the key is her organization's own, which on this platform must be single-Region.